**Anatomy of a computer use request sent after pruning**

An agent using Claude's computer use tool on the Claude API runs a model with preserved thinking. It can't use on-demand compaction (beta), so it has just pruned, removing several old screenshots at once. The next request needs attention in three places.

**The message history.** Every thinking block positioned after a removed screenshot is now invalid. If the request includes them and nothing drops them, it can fail with a 400 error. Once they are dropped, Claude works without that reasoning, which can cost more output tokens.

**The header and `thinking` field.** The API drops the invalid blocks when the request carries the `thinking-binding-controls-2026-08-01` beta header together with these settings:

```json
{
  "thinking": {
    "type": "adaptive",
    "block_binding": {
      "prefix_mismatch_behavior": "drop_block"
    }
  }
}
```

Send the header and the settings on this first pruned request and repeat them on all later ones. With a `thinking.type` of `"disabled"` or `"between_tools"`, on a model that accepts that value, `"drop_block"` doesn't work. In that case the application finds the earliest pruned screenshot and strips each `thinking` and `redacted_thinking` block after it.

**The cache markers.** Prompt caching allows four `cache_control` breakpoints. The layout for a computer use loop is:

1. One after the system prompt and tool definitions.
2. Up to three on the latest turns, each placed on that turn's final `tool_result` block and advanced with every new turn.

When a turn is a batch action (several member tool calls at once), one breakpoint is enough. Extra ones in the same batch act as one while still counting against the limit of four.